**I was scrolling the Claude marketplace and saw Cerebrium Skills. I assumed it's only for GPU jobs behind a plain REST API. Have I got that right?**

That is narrower than what the listing describes. According to its Claude marketplace listing, the Cerebrium Skills plugin is for deploying and operating real-time AI workloads on serverless GPU and CPU, so CPU workloads are covered as well as GPU ones. REST is also just one of four endpoint types that the listing names: REST, streaming, WebSocket and async. The stated scope includes both stages of the work, deploying a workload and operating it.